**`their editor did not confirm in time that it had saved their own changes to the file`**

This wording can appear in Claude Code after you accept a diff, meaning a proposed edit, in VS Code. It says that the editor gave no timely confirmation that your own changes to the file were saved. Recover in this order: save the file in VS Code, and then ask Claude to make the edit again.